**Q: How quickly does Claude Code pick up skill changes from my Claude account? I assumed it syncs both ways. Can I turn it off?**

The sync runs in one direction only. Claude Code reads skills from your Claude account and never changes anything in that account.

As for timing, skills sync when a Claude Code session starts, and Claude Code then checks for changes about every 10 minutes. To stop the sync, set `syncClaudeAiSkills` to `false` in your Claude Code settings.

Syncing needs Claude Code v2.1.273 or later, signed in with the same Claude account. It doesn't happen with an API key sign-in or on a cloud provider such as Amazon Bedrock.